**Where does the `agent_abc123` value in Managed Agents session examples come from? Do I make up my own name for it?**

You don't choose it. That value stands for the `id` that Claude Managed Agents (beta `managed-agents-2026-04-01`) returns when you call `POST /v1/agents`. Creating the agent is the required first step, because `POST /v1/sessions` can only reference an agent that already exists.

The agent request answers with something like:

```json
{ "id": "agent_abc123", ... }
```

Copy that `id` into the session request:

```json
{
  "agent": { "type": "agent", "id": "agent_abc123", "version": 1 },
  "environment_id": "env_abc123",
  "async_tools": { "type": "enabled" }
}
```

The label you do pick yourself is the agent's `name` field, such as `"Coding Assistant"`, but the session refers to the returned `id`.